Accumulated cautions are the warnings and restrictions that pile up in an agent's memory files, notes, and instruction files, and the model itself may have authored some of them. Ahead of a migration to Claude Fable 5.2, handle them in two ways. Delete any caution whose original reason is gone. Rewrite each absolute rule so that it states its scope and its reason. When a system has already ground to a halt, restarting it with trimmed memory and notes is worth considering.